A backend developer has shipped an AI agent that calls several tools and internal services. Some runs are slow, some cost more than expected, and she cannot see where along the way things go wrong.

Datadog Agent Observability is made for this view. Anthropic named it on November 4, 2026 among the development infrastructure products added to Claude Marketplace, its catalog of partner tools and services. According to Anthropic, the product traces agent execution through tools and services, so a team can follow the path that a run takes.

It helps teams improve three things about their agents: quality, performance and cost efficiency. It does so by surfacing production patterns and recommending fixes. The developer's slow runs fall under performance and her expensive ones under cost efficiency. Her team can request to buy from Datadog's listing on Claude Marketplace.